Writing an on-call runbook for a car rental company's support agent, an engineer needs a section titled "notifications went silent": what could switch them off, and what recovery looks like.

A Claude Managed Agents webhook endpoint can be auto-disabled by three triggers, and each sets `disabled_reason` to show which one applied:

- A `3xx` response, which disables it immediately: `auto-disabled: endpoint URL returned a redirect (3xx)`.
- A URL that resolves to a non-public IP at connect time, also immediate: `auto-disabled: endpoint URL resolved to an invalid address`.
- Continuous failure for a sustained period: `auto-disabled after sustained delivery failures`.

All three are reversible from the Console, where endpoints are managed under **Manage -> Webhooks**. Events emitted while the endpoint was disabled are not replayed, though. The runbook's steps are to read the reason, fix the cause, re-enable the endpoint, then list or fetch the affected resources to cover the gap.